**Q: I heard Qonto added AI agents to its banking app and that they run on Claude through AWS. Is that right?**

Yes. In late 2025, Qonto's 15-person AI Lab built AI agents into the Qonto app to take over the repetitive parts of financial admin for its small-business customers. The agents prepare payroll transfers, draft invoices and answer questions about the numbers. Anthropic's case study on Qonto states that the agents' most complex work runs on Claude, and that Qonto accesses Claude through Amazon Bedrock, with AWS listed as the partner.